**Q: We're rethinking what we charge in different countries, and we've just started landing bigger clients who want negotiated deals and invoices. Can Claude help with either of those through Paddle?**

Both appear among the capabilities in the Paddle listing on the Claude marketplace. An agent connected to the Paddle MCP server, the remote service that gives the agent tools for your Paddle account, can build and evolve your pricing model, according to the listing. That explicitly includes regional pricing and migrations, which matches your question about different countries. For the larger clients, the listing says the agent can onboard enterprise customers with custom pricing and manual invoicing.